**Q: The poller from the claude-quickstarts self-hosted Docker demo is running. How do I kick off a session, and does it have to be from the same box?**

Any terminal or machine works, provided it has the same `claude-lock.json`, the lockfile where `ant apply` recorded the resource IDs. Those IDs are keyed by the file that declares each resource, so you read them with `jq` and pass them to `ant beta:sessions create`:

```sh
agent=$(jq -r '.resources["./agents/sandbox-demo.md"].id' claude-lock.json)
environment=$(jq -r '.resources["./environments/self-hosted.yaml"].id' claude-lock.json)
ant beta:sessions create --agent "$agent" --environment-id "$environment" \
  --initial-event '{type: user.message, content: [{type: text, text: "Which tools do you have? Try each one."}]}'
```

The `--initial-event` flag supplies the session's first user message, which here asks the agent to try each of its tools.